**How to send a first message with the Zoom Team Chat API**

The Zoom plugin, a partner-built Claude plugin kept in the GitHub repository anthropics/knowledge-work-plugins, has a team-chat skill with an example called "Send Your First Message". The steps below follow that example. It is written for the Team Chat API, the Zoom interface in which each message goes out as the authenticated user.

1. **Get the scope right.** The skill names `chat_message:write` as the scope to use, and it lists incorrect scopes among the common pitfalls of sending a message.

2. **Pick a channel.** Find the ID of the channel that should receive the text. The authenticated user must be able to access that channel, a condition that the skill also flags as a pitfall.

3. **Build the body.** The smallest JSON payload has two fields. `message` holds the text, and `to_channel` holds the channel ID:

```json
{
  "message": "Hello from my integration",
  "to_channel": "CHANNEL_ID"
}
```

Here `CHANNEL_ID` is a placeholder, to be replaced with the ID chosen in step 2.

4. **Send the request.** Use the HTTP method POST and this endpoint:

```
POST https://api.zoom.us/v2/chat/users/me/messages
```

If the first attempt does not work, return to steps 1 and 2. Scope and channel access are the two items that appear under the example's "Common Pitfalls" heading.